# Design Note: How Skills Spread in a Claude Team or Enterprise Organization

Members of a Claude Team or Enterprise organization have two routes for distributing a skill they created, and control lands in a different place for each. Sharing sends the skill to specific people or groups (groups on Enterprise only) and leaves the creator in control. It works in chat and in Cowork. Publishing hands the skill to the organization's library so that anyone in the organization can install it. A skill meant for the entire organization should be published, not shared.

**Sharing defaults.** The toggles are on the "Policy" tab of Organization settings > Plugins & skills. Skill sharing starts on for Team plans, and for Enterprise plans with no skills preference set. Organizations with HIPAA readiness or other regulated configurations start with skills and skill sharing off, and an admin can turn them on. "Share with organization" and "Share with groups" both start off.

**Publishing with review.** The creator opens the skill in Customize > Skills, clicks "Publish to org," proposes one of three offering modes (Available to install, Installed by default, or Required), and can attach release notes. The final say belongs to an owner or a person with permission to review requests, who can change the mode and who picks the audience: everyone or specific groups.

**Publishing without review.** The skill goes into the library, where everyone in the organization can install it.

**Security scanning.** If the organization has scanning on, a skill must pass the scan before it's listed for other people. That usually takes a few minutes.